To guarantee structured output, a fantasy football assistant requires Claude to use a tool on every turn, and now the developer can't find any reasoning behind the lineup picks. The Claude API request sets `tool_choice` to `any`. With `any`, or with a named tool, the call is forced and the response starts with that call, so it can arrive without a thinking block, the content block that carries Claude's reasoning. The remedy has two parts. Set `tool_choice` to `auto`, so that the call is no longer forced. Then move the requirement into the prompt by saying when to call the tool, for example: "Once you have compared the players, call the lineup tool with your picks." A block still isn't certain, because with adaptive thinking Claude skips thinking on requests that it can answer directly.